A developer building a cycling-route analyzer has Claude run Python over ride data. His prompt says to start by installing his favorite mapping package, but the install never succeeds.

The cause lies in how the Claude API's code execution tool works. This tool, declared with type `code_execution_20260120`, runs Claude's code in a container on Anthropic's infrastructure. The container is fully sandboxed and has no internet access. As a result, no packages beyond the pre-installed ones can be installed at runtime, and retrying the install will not help.

The fix is to remove the install step and design the analysis around what the Python 3.11 container already has. For ride data, pandas and numpy can handle the calculations, and matplotlib or seaborn can draw the charts. Scripts also should not depend on downloading anything from the internet.